**Can I retrieve a memory on Bedrock without its body text?**

Yes. The Claude API's Retrieve a Memory endpoint on Amazon Bedrock accepts an optional query parameter named `view`, of type `BetaManagedAgentsMemoryView`. It decides whether a `memory` or `memory_version` in the response carries its `content`. A memory is a text document inside a memory store, and `content` holds that text. To leave it out, request the basic view:

```
GET /anthropic/v1/memory_stores/{memory_store_id}/memories/{memory_id}?view=basic
```

With `view=basic`, the `content` field comes back as `null`. If you omit `view` on a retrieve call, it defaults to `full` and the text is included.